**The four hill-climb goals side by side**

Before anything is edited, `/claude-api hillclimb` has the user settle one question: what should this climb on a Claude-powered app optimize? The choices list metrics and perf fields (performance columns such as cost and latency) that the eval actually records. The question is always asked, since "make the number go up" is one purpose among several and the loop behaves differently for each.

| Goal | What the loop pursues | Role of the headline metric | Note |
|---|---|---|---|
| Raise quality | A higher headline metric | Target | Recommended for a new eval whose score has obvious room |
| Cut cost | Lower cost per request | Held within noise of baseline | Needs `cost_usd` in `perf_fields` |
| Cut latency | Lower latency | Held within noise of baseline | Needs `latency_s` in `perf_fields` |
| Migrate | A move to another model | Recovered on that model | Name the destination model in the goal question |

The headline metric is the eval's main quality score. `perf_fields` lives in `_state.json`, the climb's state file. For the two efficiency goals the field must be listed there even when it was passed over as a display column in build-eval, the stage that created the eval.

Whichever row applies, write it into `_state.json`. The `goal` object takes three keys: `target` for the quantity being moved, `direction` for which way, and `hold` for metrics to keep steady. Lowering cost while preserving accuracy looks like this:

```json
"goal": {"target": "cost_usd", "direction": "lower", "hold": ["accuracy"]}
```

Skipping this record risks a resumed session quietly reverting to climbing the score.